**Q: I've always set `stream: true` in the Python SDK and stitched the events together myself. Is that still the best approach?**

It works, but it isn't the recommended way. In the Claude API's beta Messages API (`POST /v1/messages`), setting `stream` to `true` streams the response incrementally using server-sent events, and the SDKs then return a raw event stream. That raw stream is what you've been assembling by hand.

In the TypeScript, Python and Ruby SDKs, the recommended way to stream is `messages.stream()`. It sets `stream` for you and accumulates the events into the final message, so your own stitching code isn't needed. The underlying body parameter is an optional boolean:

```json
{"stream": true}
```